The **MCP Tool User** role (`roles/mcp.toolUser`) is a Google Cloud role that each user needs in order to work with BigQuery through Claude Desktop on third-party inference. It is granted together with whatever BigQuery roles that user's queries require, not instead of them. In the same preparation step, the BigQuery MCP server is enabled in the Google Cloud project that holds the organization's BigQuery data.